An IT architect at an insurance firm has bought one tool for data entry, another for onboarding and a third for routine checks, and the same complaints keep returning. He asks what other institutions do differently. According to Anthropic's financial services guide to building autonomous AI agents, leading teams are not patching each problem with point solutions, meaning separate fixes aimed at one problem apiece. They are deploying AI agents that tackle interconnected challenges while working within existing constraints. The guide makes this claim after describing repetitive staff work, customer loss and rising compliance complexity as hidden costs of manual operations. Both parts matter for the architect: the agents it describes address linked problems, and they do so inside the constraints that an institution already has.